**Troubleshooting: a Delete Plugin request fails**

*Applies to:* `DELETE /v1/organizations/plugins/{plugin_id}` in the Claude Plugins API, the method that permanently deletes a Plugin.

**Start with the response body.** Delete Plugin has two error codes of its own, and each one appears as the value of `error.details.error_code`:

| `error.details.error_code` | HTTP status |
|---|---|
| `cmek_key_disabled` | 400 |
| `sandbox_egress_restricted` | 403 |

The endpoint can also return the general HTTP errors that any method of the API may return, so these two codes are not the full set of failures.

**Status 400 on a Plugin that comes from a repository.** Deletion through this endpoint works only for a Plugin in a `manual` marketplace. When the Plugin is synchronized from a repository, the request is answered with 400, and the fix is to remove the Plugin from that repository. Since `cmek_key_disabled` also uses status 400, the status number by itself does not tell you which problem occurred.

**Check the organization type.** Only Claude Enterprise organizations have the Plugins API. A Claude Platform (Claude Console) organization cannot call it, and an organization with HIPAA readiness enabled cannot either.

**Check the key.** The accepted credential is an Admin API key with the `write:plugins` scope. Confirm both parts: that the key is an Admin API key, and that it holds this scope.

**Check the headers.** A missing `anthropic-beta: ce-plugins-2026-09-01` header is not a fault on its own, because that header is accepted but optional. A request sent without it, however, must carry `anthropic-version`, for example `anthropic-version: 2026-10-21`. If both headers are absent, add one of them.